**The test file rule in the anthropic-sdk-php REVIEW.md**

`REVIEW.md` in anthropics/anthropic-sdk-php has reviewers report as "Important" a new test file for a class that already has one. It also fixes where a first test file goes in the Anthropic SDK for PHP. A class in the first directory below that has no test file gets one in the second:

```
src/Lib/<Area>/
tests/Lib/<Area>/
```